Ingrid's agent was created without complaint, with its skills stored in an S3 folder. Now every start of a session's sandbox fails with `s3_mount_error`, and a teammate using another environment gets a 400 error when creating a session.

Both symptoms can come from the runtime. For an `s3_mount` skill entry in Claude Managed Agents on Amazon Bedrock (beta), which mounts an S3 folder of skills into the sandbox, the session's `environment_id` must name an AgentCore Runtime on platform version V2, or an endpoint of one. That runtime's image must also be able to mount S3 folders. When these conditions are not met, the create-session request fails with a 400 error, or every sandbox start fails with `s3_mount_error`.

Ingrid should point `environment_id` at a qualifying runtime. The Claude Managed Agents for Amazon Bedrock guide shows how to build an image that can mount S3 folders.